Midway through a session, a recruiting assistant on Claude Fable 5.2 learns that a job opening has closed. Its backend appends a system note straight after Claude's last plain-text reply and gets a 400. The developer first suspects that earlier reasoning was invalidated.

The cause is placement. The Claude API accepts a mid-conversation `role: "system"` message in two positions: after a user message, or after an assistant message that ends in a server-tool result. Anywhere else is a 400, and it is not a binding failure of preserved thinking, the check that ties each `thinking` block to the conversation before it.

The fix is to hold the note until the recruiter's next message or a `tool_result` message arrives, then append it there. A plain system message needs no beta on Claude Fable 5.2; adding `clear_at` requires `mid-conversation-system-clear-at-2026-08-21`.